# Decision guide: three ways to install Claude for Word

Claude for Word, the Word add-in for Pro, Max, Team, and Enterprise plans, reaches users by three routes.

## One person: self-install

Open the "Claude for Microsoft 365" listing on Microsoft AppSource and select "Get it now". Then open Word, activate the add-in, and sign in with a Claude account.

## An organization that allows the Office Store: standard deployment

In the Microsoft 365 Admin Center (admin.microsoft.com), an admin turns on "Let users access the Office Store" under Settings, Org Settings, User owned apps and services. Next, the admin opens Settings, Integrated apps, Add-ins, searches Microsoft AppSource for "Claude for Microsoft 365", and assigns it to the organization or to specific users or groups.

## An organization with the Office Store disabled: custom manifest

Where "Let users access the Office Store" is off, admin-deployed add-ins may not appear for users. The workaround is the manifest XML file at https://pivot.claude.ai/manifest-word.xml, saved to a secure location. From Settings, Integrated apps, the administrator selects "Upload custom apps", "Office Add-in", and "I have a manifest file on this device", then uploads the file. The assignment options are the entire organization, specific users, specific groups, or the administrator alone for testing. Selecting "Deploy" completes the process.

## Check the admin role first

The Integrated apps page does not recognize roles activated through Microsoft Entra Privileged Identity Management (PIM), so deployment from such a role fails. Microsoft tracks this known issue under ID 11126536. Use an admin account whose required role is permanently active, not PIM-eligible. Self-install remains available to individual users.